A warehouse and replenishment lead has empty shelf slots, unconfirmed deliveries, and promotions that take too long to set up. He asks whether AI agents have moved numbers like these anywhere. Anthropic's case study of Duvo reports four results from workflows at the online grocer Rohlik Group, beyond its price monitoring. Promotional setup dropped 65-70%. Chasing during supplier onboarding fell 50-70%. Supply chain planning raised product availability from 78% to 93% in two weeks. Inbound delivery confirmations rose from 52% to 90%, with every supplier covered daily. Duvo co-founder and CPTO Marek Paris said the gains did not come from someone building an integration: "Duvo works through the same screens the team was using." Duvo's agents are built entirely on Claude.